**Giving local Claude Code sessions your own variables in Desktop**

Your own variables reach a local session in the Code tab of Claude Desktop when the session starts from a saved local environment that contains them, and only sessions started from it get them. Entries for `API_TIMEOUT_MS`, `ANTHROPIC_BASE_URL` or another variable that Desktop sets may be overridden by Desktop's value. To add variables, open **New environment** or **Edit environment**, type one `KEY=value` per line under **Environment variables**, confirm with **Create environment** or **Save**, and begin a new session there.